`CLAUDE_CODE_PROJECT_DIR_NAME` changes how the TypeScript Claude Agent SDK keys entries in a `SessionStore`, the adapter that mirrors transcripts to external storage. Set it beside `CLAUDE_CONFIG_DIR` in a query's `env` option, and the SDK uses that name, not the working directory, for the query's entries and for its `resume` and `continue` lookups. This requires Agent SDK v0.3.234 or later. Standalone helpers such as `listSessions` and `deleteSession` accept no `env` and read the process environment, so set `CLAUDE_CONFIG_DIR` and the same name in the host process environment as well.